Hard disqualifiers, in the `customer-inquiry-intake` skill of Anthropic's Claude for Manufacturing plugin, are violations that end the automated sequence at the manufacturability check instead of feeding the bid score. There are three: the wrong process entirely, a part outside the size envelope, and a certification the plant does not hold. When one applies, the skill returns a no-bid recommendation with its specific reason before customer questions are drafted. Only the sequence stops. The inquiry stays open, nothing about it is cancelled or closed, and the estimator can override and proceed.